Every night a release engineer's job loops over thirty plugin collections, some zipped and some in public GitHub projects, and fires off a check for each at once. She assumed the zip checks and the GitHub checks had separate allowances, yet the job keeps running into the limit.

In the Plugins API for Claude Enterprise organizations, Validate Plugin Marketplace Archive allows 10 requests per minute per organization, and Validate Plugin Marketplace Repository draws on that same 10. Splitting work between the two endpoints adds no capacity. She should pace the loop so that archive and repository validations together stay at or under 10 a minute.

A second budget applies as well. Each validation request also counts toward the 300 requests per minute that Plugins API `GET` requests share, so her checks use up part of that allowance too.